Over a long Claude Code session, many things compete for the same limited space: earlier messages, the contents of files, output from commands, the CLAUDE.md file, auto memory, any skills that have loaded, and system instructions. All of them sit in Claude's context window, which grows fuller as the work continues. A user who wants to see what is taking up that room runs `/context`.